**I saw a Code with Claude talk listed about Asana and Claude agents. What case does it make? Is it another "AI as a helpful assistant" pitch?**

Its description argues for something beyond assistance. The session is "Building with Claude Managed Agents and Asana AI Teammates," from Code with Claude in San Francisco. The description opens with a diagnosis: "Most of the AI value in your organization is locked in isolated experiments." It says this state of affairs is not the "Agentic Enterprise" that has been promised. The alternative it puts forward is AI that can help people ideate, orchestrate and complete the work, and it contrasts that with a support-only role in the words "Not just support." These are the session's own claims about organizations and AI. Its page on claude.com offers a recording to watch.